Nadia supports a newsroom and needs Claude caps for a handful of editors only. Her script downloads the whole company 20 rows at a time and then throws most of them away.

Three optional query parameters on `GET /v1/organizations/spend_limits/effective` fix this. The endpoint belongs to the Claude Enterprise Admin API, in public beta for Enterprise plans with usage credits enabled, and needs the `read:spend_limits` scope. The `user_ids[]` parameter narrows results to as many as 100 `user_...` IDs and defaults to all members. The `limit` parameter sets rows per page from 1 to 1000, with a default of 20. The `page` parameter takes the `next_page` cursor from a previous response. Nadia repeats the bracketed name for each editor:

```
GET /v1/organizations/spend_limits/effective?user_ids[]=user_01AbCdEfGh&user_ids[]=user_01JkLmNoPq
```

An ID that isn't a current member is silently omitted from `data`, so she may receive fewer rows than she asked for.